**True or false: five access beliefs about Claude Models on Google Cloud (Anthropic managed)**

**"An identity with `roles/claude.viewer` can edit workspace resources."** False. Claude Viewer is read-only. Its permissions are every `get` and `list` permission on workspace resources.

**"The service agent's grants can be deleted once setup is over."** False. The service agent is created for the project when `claude.googleapis.com` is enabled, and its role grants must remain. Taking them away makes Claude Models on Google Cloud (Anthropic managed) stop working in that project.

**"The checkbox on Google's consent screen is optional."** False. Google might show this screen when you open the Claude Console, and you select the account that you use in the Google Cloud console. If the box **See, create, edit, and delete your Anthropic-managed Claude Platform resources** is shown and you click **Continue** without selecting it, the Claude Console can't connect and prompts you to retry.

**"Trusted is the last-resort way to allow the Claude Console app."** True. In the Google Admin console, **Trusted** under **Access to Google data** opens all Google services, restricted or not. It doesn't confine the app to the scopes the Claude Console requests (`openid`, `email` and `https://www.googleapis.com/auth/claude.api`), so use it only when **Specific Google data** and **Limited** are both unusable. **Limited** reaches unrestricted services only, which suits an organization that restricts none.

**"The administrator always starts with Configure new app."** False. An app that already appears under **Configured apps** is edited by pointing to it and clicking **Change access**. One that someone requested is handled through **Apps pending review** and **Configure access**. The **Scope** and **Access to Google data** choices are then the same as for a new app.